**Will lighter requests buy more headroom?**

A call-center training simulator runs long role-plays through Claude in Microsoft Foundry and often reaches its rate limits at peak hours. The lead engineer wonders whether sending only the newest messages would raise the ceiling or lower the bill, and whether that's even possible on Foundry.

It's possible with message threads, a beta Messages API feature (header `message-threads-2026-08-12`) offered on the Claude API, Claude Platform on AWS, Claude Models on Google Cloud (Anthropic managed), and Claude in Microsoft Foundry. Threads won't solve the capacity or cost problem, though: pricing and rate limits are the same with or without them. The API rebuilds the conversation before calling the model. What the simulator gains is smaller requests and a time to first token that stays lower and steadier as a role-play grows.